**Adding an existing agent to a coordinator's roster**

Before an existing agent joins a multiagent roster in Claude Managed Agents, compare its geography pin with the coordinator's. If the coordinator is pinned to `"us"`, the new member needs `"us"` too, like every other member. If the coordinator has no pin, the member must have none either. The value to compare is `inference_geo` in each agent's `model` object, and the requirement is that rosters be geo-uniform: one shared value throughout, or unset throughout.